**`user.custom_tool_result` in Claude Managed Agents**

`user.custom_tool_result` is the event type that delivers a custom tool's output to a Claude Managed Agents session. The application posts it with `client.beta.sessions.events.send` in the Python SDK. Its `custom_tool_use_id` field holds the `id` of the `agent.custom_tool_use` event being answered, and `content` holds a text block, here the result serialized as JSON. The session resumes after the result is posted.

```python
client.beta.sessions.events.send(
    session_id=session.id,
    events=[
        {
            "type": "user.custom_tool_result",
            "custom_tool_use_id": custom_tool_use_id,
            "content": [{"type": "text", "text": json.dumps(result)}],
        }
    ],
)
```